**Respond in channels (Claude Tag, Team plan): turning it back on**

**Respond in channels**, on the **Slack** page of Claude Tag admin settings, is the Team plan's single switch for `@Claude` in Slack channels. Turning it on again makes everything set on the **Slack** page and on each workspace's and channel's page apply once more, including bundles and custom instructions. One exception holds: a workspace that was turned off on its own stays off, and so do its channels.